**A colleague insists the URL on a vault credential must match the agent's MCP URL character for character, trailing slash and all. True?**

That's stricter than the real rule. Claude Managed Agents (beta) normalizes both the credential's `mcp_server_url` and the agent's `mcp_servers[].url` before it matches them. The scheme and host are lowercased, and default ports and trailing slashes are removed.

Take an agent that declares `https://api.githubcopilot.com/mcp/`. A credential for `https://api.githubcopilot.com/mcp` matches, and so does `https://API.githubcopilot.com/mcp/` or the same URL with the default port written out. Three kinds of difference do prevent a match: another path, another subdomain, or a non-default port. When MCP calls fail to authenticate, those three are the parts of the URLs to compare.